DataHub Cloud is a plugin that appears in the Claude marketplace on claude.com. It works through the DataHub Cloud MCP server, and its listing names four things it is for: searching the catalog, tracing lineage, checking data quality, and writing SQL grounded in real metadata. With the plugin added, Claude can look through the DataHub catalog, follow where data comes from, and base the SQL it writes on the metadata that the MCP server provides.